**What's inside `container` and `context_management` in a Claude Messages API response?**

The beta reference example of a 200 response from `POST /v1/messages` shows both objects. `container` has an `id`, an `expires_at` timestamp and a `skills` list, where the entry names a `skill_id`, `type` and `version`. `context_management` holds an `applied_edits` list, whose entry has the type `clear_tool_uses_20250919` with the counts `cleared_input_tokens` and `cleared_tool_uses`.

```json
"container": {
  "id": "container_011CpZohnwH4vuy7gazohgSP",
  "expires_at": "2019-12-27T18:11:19.117Z",
  "skills": [
    {"skill_id": "pdf", "type": "anthropic", "version": "latest"}
  ]
},
"context_management": {
  "applied_edits": [
    {
      "cleared_input_tokens": 0,
      "cleared_tool_uses": 0,
      "type": "clear_tool_uses_20250919"
    }
  ]
}
```

Both are top-level fields of the message, next to `content` and `usage`. The example response comes from the model `claude-opus-5-5`.